# Design note: safeguards in Claude Code that match what they claim

A safeguard misleads when what it displays or promises differs from what it enforces. Three Claude Code changes from August 2026 each removed a mismatch of that kind.

**Read-deny rules in the macOS sandbox.** A wildcard read-deny rule blocks reading of every path that matches a pattern, for example:

```
**/.env
```

Version 2.1.236 (August 19, 2026) strengthened such rules on macOS in three respects. A deny pattern wins even inside a region where reads are otherwise allowed. When the pattern matches a directory, the contents of that directory are covered too. Renaming a denied file does not get around the rule. The change was released for macOS specifically.

**The git status check in auto mode.** Auto mode, where a classifier reviews Claude's commands, looks at git status. A repository configured with `status.showUntrackedFiles=no` could make that check report a clean tree. The same 2.1.236 release fixed this, and the setting no longer fools the check.

**Permission dialogs.** These dialogs ask you to approve an action and can offer a "don't ask again" choice. Version 2.1.235 (August 18, 2026) made both the displayed text and the "don't ask again" options always correspond to what the grant would actually cover. If the contents of a request cannot be shown in full, the dialog withholds "don't ask again", so a missing option on a request of that kind is intended behavior.